To give a Claude Managed Agents (beta) agent the ability to start workflow runs, in which many agents work through a job in phases in the background, set its `multiagent` field as in this Python argument to `client.beta.agents.create`:

```python
multiagent={"type": "multiagent_20261001", "workflows": {"type": "enabled"}},
```

Leaving out the `workflows` member would also enable dynamic workflows, since enabled is that type's default, but stating it explicitly is advised. The `multiagent_20261001` type is not accepted on Amazon Bedrock.